Climate change trends, athlete performance data, follower growth on social platforms, student learning progress and health data from wearables are not financial data, yet all appear as possible adaptations of a finance app. The README of Anthropic's Claude Financial Data Analyst quickstart groups them under environmental data analysis, sports performance tracking, social media analytics, educational progress tracking, and health and fitness monitoring, while noting that financial analysis is the app's primary design.